Lucia administers Windows PCs for a chain of veterinary clinics. She is adding timing and proxy values for Claude Desktop to a registry policy, and wants to know which values set elsewhere will stop counting.

In Claude Desktop 18.19841.0 or later, setting one of these keys in a managed profile or policy makes the app take its related keys from that profile alone, ignoring the local configuration, a bootstrap server and the Enterprise Admin Console:

| Key set | Also taken from the profile alone |
| - | - |
| `installedUpdateEnforcementHours` | `installedUpdateEnforcementEnabled` |
| `relaunchEnforcementHours` | `configRecheckIntervalMinutes` |
| `configRecheckIntervalMinutes` | `relaunchEnforcementHours` |
| `egressProxyUrl` | `egressProxyPacUrl`, `relaunchEnforcementHours` |
| `egressProxyPacUrl` | `egressProxyUrl`, `relaunchEnforcementHours` |

A related key that Lucia leaves out takes its default, so when she sets a proxy, she also sets `relaunchEnforcementHours` if she wants another value. Earlier versions handled most of these app-behavior keys as a single group.